"I have a token from Google, so why would I need another?" The question comes from a developer whose crossword-clue generator runs on App Engine and is about to send that token along with its Claude API requests.

Workload Identity Federation on Google Cloud involves two separate tokens. The first is the Google identity token from the metadata server, which proves which service account the workload runs as and expires after roughly 1 hour. The workload exchanges it at `POST /v1/oauth/token` for the second, a short-lived Claude API access token. A successful exchange returns it as `access_token`, beginning with `sk-ant-oat01-`, together with `expires_in`, its lifetime in seconds.

Calls to the Claude API use that second token. Given a token provider, a function returning fresh Google identity tokens, the Anthropic SDK performs the exchange and the refresh by itself.